**What's the worst that happens if I skip pinning and an MCP server edits its tools mid-chat? Claude just sees the new ones, no?**

The request itself can be rejected. With the MCP connector (beta) in the Claude Messages API, an unpinned tool list that changes during a conversation can make the next request fail the prefix check on thinking blocks, and the API answers with a 400 error.

Fixing the list in place is the defense. Use the `mcp-client-2026-09-15` or `mcp-client-2026-11-21` beta header, under which the API records each server's tools in an `mcp_tool_listing` block. Return the assistant message unchanged under the same header, or copy the block's `tools` into the server's `mcp_toolset` entry, and the API stops asking the server for its list.